A robotics lab runs the stack that connects Claude to its experiment-tracking server on a small, nearly full Kubernetes cluster. After a Helm upgrade, one new pod sits unscheduled and the rollout never completes.

For a Claude Enterprise MCP tunnel, a new pod in `Pending` means checking that the cluster has room for the pod that a rollout adds.

If the pod reaches `Running` but isn't Ready, two causes need checking: whether the tunnel client can connect, which its `doctor` command tests, and whether the tunnel is at capacity. The lab checks both, since `doctor` passes for a tunnel at capacity.

For a status that has no specific fix of its own, they run the following, correct what it names, and apply the change:

```bash
kubectl -n mcp-tunnel describe pod <pod>
```